**Decision Guide: Which People Does an AI Scaling Need Call For?**

Anthropic's Enterprise AI Transformation Guide for Life Sciences names several groups of people who help spread AI beyond pilots. Some are experienced users who mentor colleagues. Others belong to a center of excellence, the guide's term for a specialized team dedicated to sustaining and expanding AI capability. The cases below match a need to the guide's recommendation.

**If a colleague is just starting out with AI,** consider peer learning and mentorship. The guide suggests pairing the newcomer with an experienced user. The formats it lists are regular check-ins, shadowing in real workflows, and problem-solving sessions.

**If the question concerns integration or data flows,** it matches the technical architects whom the guide places in the center of excellence.

**If a scientific need has not yet been connected to a use of AI,** look to the center's domain experts. Anthropic recommends including them from each major function, and their role is to translate scientific needs into AI opportunities.

**If performance needs tuning, or someone must watch for new capabilities,** the work fits the center's data scientists, who tune performance and spot emerging capabilities.

**If siloed thinking is the concern,** examine how the center is composed. The guide recommends cross-functional representation as the feature that prevents it.

**If it is unclear who answers for the center's work,** revisit its structure, because Anthropic's guide says that centers of excellence should be structured with clear accountability.